At a ski resort, three guest-facing bots run on `claude-haiku-4-5`, `claude-opus-4-6` and `claude-opus-4-8`. The developer copies one configuration to all three so that each can ask `claude-haiku-5-5` for guidance. Two bots work, and the one on `claude-opus-4-8` returns `400 invalid_request_error`.

The configuration is a definition for the Claude API advisor tool (beta), which lets an executor (the request's `model`) consult an advisor model. `claude-sonnet-5` and `claude-haiku-5-5` share the same short list of executors they may advise: `claude-haiku-4-5`, `claude-sonnet-4-6`, `claude-sonnet-5`, `claude-haiku-5-5` and `claude-opus-4-6`. They are not valid for `claude-opus-4-7`, `claude-opus-4-8` or any other executor, so switching to `claude-sonnet-5` would fail in the same way.

The third bot needs its own definition, with an advisor that `claude-opus-4-8` accepts:

```json
{
  "type": "advisor_20260301",
  "name": "advisor",
  "model": "claude-opus-4-8"
}
```